**Decision guide: who should hold the Enterprise Frontier Safeguards bucket?**

A platform using Enterprise Frontier Safeguards (EFS) can hold the storage bucket itself or let a customer hold one. These questions settle the choice for a given customer.

*Must the customer keep safety data in their own cloud account, or be able to revoke their key?* Those are the two cases that call for a customer's own bucket and key.

*Must the platform keep its prompts from this customer?* Then the platform should hold the bucket. Encryption in a customer-held bucket does not remove the exposure. A customer who both holds the bucket and sends requests might infer text that the platform adds to those requests, including the system prompt, tool definitions and tool results. This can happen even when no Safety Case exists. A platform that goes ahead with a customer-held bucket should leave secrets out of all that text.

*Can the customer commit to keeping the storage?* Once a workspace has used the customer's bucket, the platform cannot delete its storage destination. The customer should plan to retain the bucket, any key, and Anthropic's access to both.

*How widely would a failure spread?* If the platform's bucket or key fails, all customers whose traffic uses it are affected. If a customer's bucket or key fails, usually that customer alone is affected.